**Who a Claude Code telemetry record belongs to**

Claude Code can export metrics and events through OpenTelemetry (OTel), and both kinds of record share a set of standard attributes. Several of them describe the person and organization behind a session, and they come from different places.

Two account attributes appear when the user is authenticated. `user.account_uuid` holds the account UUID, while `user.account_id` holds the account ID in the tagged format that Anthropic admin APIs use, such as `user_01BWBeN28...`. One variable, `OTEL_METRICS_INCLUDE_ACCOUNT_UUID`, governs both, and its default is true.

A second group is always sent when Claude Code has a value for it. `organization.id` is the organization UUID of an authenticated session. `user.email` comes from the user's sign-in, or from the session's own credentials in a cloud session. `terminal.type` is added whenever the terminal is detected, with values like `iTerm.app`, `vscode`, `cursor` or `tmux`.

`user.id` has two meanings. Outside Claude apps gateway sessions, it is a random anonymous identifier that Claude Code creates on first run and keeps in `~/.claude.json`. It holds no personal information, has no derivation from the Claude account, and has no setting. If the file is deleted, the next run generates a new value unrelated to the old one.

In a session signed in to a Claude apps gateway through `/login`, the CLI stamps exports with the authenticated identity instead. `user.id` becomes the subject from the identity provider (IdP), `user.email` is the signed-in address, and `user.groups` lists IdP group membership in one comma-separated string. These exports also carry `identity.source: gateway-oidc`. Because the gateway identity is applied last, any `user.*` or `identity.*` key supplied through `OTEL_RESOURCE_ATTRIBUTES` is ignored on those sessions.